**VPNs, bad certificates and unresolvable hosts in Claude Tag gateway setup**

A gateway that sits behind a VPN, presents an invalid TLS certificate, or has a host that doesn't resolve publicly can fail Claude Tag's test regardless of how it handles tokens. All three problems concern whether Claude can get to the address over HTTPS from the internet. Internet reachability is the first item to examine when the connection check in the **Connect a gateway** dialog of Federated agent access ends with "The check didn't pass."